Visitors to a science museum type remarks at a kiosk, and the remarks scroll across a lobby screen. The contractor has the screening instructions written but is unsure how to package the request: which model, how long a reply to allow, and where the instructions go.

Anthropic's moderation examples for the Python SDK use one small call to the Claude API:

```python
import anthropic

client = anthropic.Anthropic()

response = client.messages.create(
    model="claude-haiku-4-5-20251001",
    max_tokens=200,
    messages=[{"role": "user", "content": assessment_prompt}],
)
```

The model `claude-haiku-4-5-20251001` is a Haiku model, picked for lower costs. `max_tokens` is set to 200 for the short JSON verdict. The `messages` list holds a single `"user"` entry, and its content is the entire `assessment_prompt`: the visitor's remark, the unsafe categories and the required response format, all in one string. The yes/no example and the risk-level example both send exactly this request.